The Patlytics web app is where deeper patent work takes place, according to the Patlytics listing in the Claude marketplace. Examples include freedom-to-operate opinions, infringement and invalidity claim charts, and patent drafting. The Patlytics connector, whose five tools are read-only, links to the web app from every result it returns.